Booking a stay, making a payment, or looking for hotels, flights, car hire, package holidays, short-term urban stays in city apartments or aggregate price statistics all fall outside what one European holiday home plugin for Claude handles. That plugin is Novasol, whose Claude marketplace listing limits it to searching self-catering holiday rentals.